**Q: `/ultrareview` won't upload my local repo on my Mac. What does it expect from git?**

Claude Code 2.1.285 (September 29, 2026) changed the `/ultrareview` upload rules on macOS and Linux. Check your checkout against them:

- **Git version:** uploading a local repository requires git 2.31 or newer.
- **Separate git directory:** checkouts made with `--separate-git-dir` are refused.
- **Symbolic refs:** these are left out of the upload, and a checkout whose current branch is a symbolic ref is refused with an explanation.
- **Partial clones:** on git 2.31 or newer, a partial clone is sent as a working-tree snapshot.

Start with your git version, since anything older than 2.31 misses the requirement. After that, look at how the checkout was created and what the current branch is.